**I'm new to this. What does it mean that ABC Legal treats its agents "as code," and why would a company do that?**

It means each agent is written down as files in a repository. When ABC Legal, a legal document delivery company, first deployed Claude Managed Agents, CTO Brandon Fuller had the team define every agent this way because he believes code is the natural form for an agent to take. His reasoning, in his own words, is that "an agent is really just structured text, a prompt plus configuration, and anything that is text can live in a repository where the whole company can see it, review it, and improve it."